A tutoring platform wants to know how much model usage each homework-review run consumes, so it can compare courses. The current workaround counts characters in the agent's visible replies and guesses from there.

Claude Managed Agents reports usage directly, so the guess can go. Each run of an agent is a session, and the session's event stream includes `span.model_request_end` events. Those events are where usage lands. Reply text and status events such as `session.status_idle` are the wrong places to look for it.

The platform's runtime code already reads the stream to detect when a run stops. It can add one more case: whenever an event is `span.model_request_end`, record the usage it carries against the session's ID and the course. Opening the stream before sending the kickoff event puts that recording in place from the start of the run.